# Three Things to Settle Before Cutting Claude API Spend

The `/claude-api cost-optimize` workflow reduces what a project pays per completed task on the Claude API. It opens with Step 0, which fixes three items before any cost lever is sized: the scope (which code is audited), the quality bar (how output quality is checked), and the baseline cost per task (the number that savings are measured against). All three go at the top of the report. The baseline may not be known yet, and writing "pending Step 1" in its place is acceptable until the profiling step supplies it.

Answers come first from the request and the repository, and from the user where those are silent. This differs from the `prompt-audit` subcommand, which audits prompts, skills and tool descriptions. Cost optimization is interactive by design and is not expected to complete in one shot. When a lever lacks context, or a step would spend real money, the workflow works through it with the user rather than assuming.

Scope follows a simple rule. A request that names files or directories has defined the scope. A request that names nothing puts every place the project calls the Claude API in scope: request builders, agent loops and batch jobs.

The quality bar is whatever the project uses to judge its LLM calls, whether an eval, a test suite or outcome checks. It matters because a lower bill alone proves little. With no such check, a saving and a regression look the same, so a missing quality bar is stated prominently in the report.